**I told Claude "go ahead" in my project chat, but one thread still says it's waiting on me. Is it stuck?**

It isn't stuck. It's waiting for an answer in a different place. In Claude Code Projects (public beta), a project is one conversation where Claude coordinates work and starts a thread for each task. When a thread needs your approval, the permission prompt shows up inside that thread, and the thread holds until you respond to it there. Telling Claude to proceed in the project conversation doesn't count as the approval, so the thread keeps waiting.

To unblock it, click the thread in the conversation, or its row in the **Threads** tab of the Overview pane, and answer the prompt. Threads that need your approval are listed under **Waiting on you**.